The beta Messages interface carries the `interleaved-thinking-2025-05-14` header, which lets manual extended thinking continue between tool calls on the Claude API. In the Anthropic Python SDK the method is `client.beta.messages.create`, and the header name goes in its `betas` list. The `ant` CLI equivalent is `ant beta:messages create --beta interleaved-thinking-2025-05-14` with a YAML heredoc. Claude Sonnet 4.6 still honors the header, though it is deprecated on that model. This Python call targets Claude Haiku 4.5:

```python
import anthropic

client = anthropic.Anthropic()

calculator_tool = {
    "name": "calculator",
    "description": "Perform arithmetic calculations.",
    "input_schema": {
        "type": "object",
        "properties": {"expression": {"type": "string"}},
        "required": ["expression"],
    },
}

response = client.beta.messages.create(
    model="claude-haiku-4-5-20251001",
    max_tokens=16000,
    thinking={"type": "enabled", "budget_tokens": 10000},
    tools=[calculator_tool],
    messages=[{"role": "user", "content": "What is 84 times 37, minus 250?"}],
    betas=["interleaved-thinking-2025-05-14"],
)
```